**Q: I figured the memory side of `/productivity:update` only handles terms it's never seen. Details about projects it already knows just get ignored, correct?**

Not correct. The `update` skill in the productivity plugin (anthropics/knowledge-work-plugins) includes an enrichment step, on the reasoning that tasks often contain richer context than memory. It tells Claude to extract four things and update memory with them. Links found in tasks go into project or people files. Status changes, such as "launch done", update the project's status and demote the item from CLAUDE.md. Relationships, as in "Todd's sign-off on Maya's proposal", are cross-referenced between people. Deadlines are added to project files.